**Which types come into scope for each phase of a Rust batch program?**

Each phase of working with Claude's Message Batches API calls for its own types in the Anthropic Rust SDK. Building entries takes `BatchCreateRequest` and `BatchCreateRequestParams`. Polling compares against `MessageBatchProcessingStatus`. Reading outcomes matches on `MessageBatchResult`, and checking why a message stopped uses `StopReason`. The first four sit in the `batches` module, while `StopReason` sits one level higher:

```rust
use anthropic::types::messages::StopReason;
use anthropic::types::messages::batches::{BatchCreateRequest, BatchCreateRequestParams, MessageBatchProcessingStatus, MessageBatchResult};
```